# On-call runbook: image rejections in a Claude pipeline that forbids resizing

**Applies to** services whose Messages API image blocks set `"transformations": {"oversized_image": "error"}`. Such blocks are called marked images, and the API refuses them when it would otherwise shrink them.

**1. The message says the image "would be downsized to" a size.**
Scale the image to the reported dimensions and resend. That target accounts for every model named on the request: it is the largest size, at the image's aspect ratio, that all of them accept. If exact dimensions don't matter for this image, set its `oversized_image` to `"downsize"` instead.

**2. The same message arrives with no leading position.**
The image came by URL or file ID. The API checks those only at Messages time, once it has fetched the bytes, and the error does not identify which image failed. Compare the dimensions quoted in the message with the images in the request. Embedded base64 images are named by position and can be pre-checked with the Token counting endpoint.

**3. The message says the source dimensions could not be determined.**
The API rejects a marked image of unknown size and does not pass it along. This message differs from the resize message in step 1.

**4. The image exceeds 8,000 px on its longest side, or the stricter per-image limit on many-image requests.**
These hard limits are separate rejections. Changing `oversized_image` to either value has no effect on them.

**Causes to rule out when coordinates look wrong.** A marked image never reaches a model resized, and this holds in every mode of the server-side fallback beta. The setting covers resizing only: padding, which never discards content, still happens, as do format conversion and orientation correction.